Orchestrator overhead has three parts: a plan, a handoff and a merge. A frontier Claude model that delegates to cheaper workers pays for all three, while a single model gets them for free. That makes the orchestrator architecture the wrong choice for work that is one dependent chain or that fits in a single context window. In every such case that Anthropic measured, the coordinator's model running alone at lower effort came out ahead.